**What can undo an accepted risk without any action from us?**

*One control in our Compliance API Security posture response has `status` `failed_check_accepted_risk` and `rating` `passed`. Can that rest on anything that Anthropic controls?*

Yes: the wording of the control's current value, the text such as `"Off"` that the response reports in `current_value`. If Anthropic rewords a current value, an accepted risk on it is not in effect, even though nobody in your organization edited the setting. This matters for counts, because the `passed` rating includes controls with an accepted risk in effect. For entries whose status is `failed_check_accepted_risk` or `attested_accepted_risk`, keep the `current_value` text from earlier responses so that you can spot a rewording.